**Schema validation is already on for my Claude tools, so is the `stop_reason` check redundant?**

It isn't, because the two answer different questions. Zod confirms that fields exist and have the right types; it cannot tell whether generation finished. An input cut off by `max_tokens` can still match the schema. In a streaming TypeScript tool runner (`client.beta.messages.toolRunner` with `stream: true`), inspect every turn that contains a `tool_use` block:

```typescript
class TruncatedToolInput extends Error {}

const message = await messageStream.finalMessage();
const hasToolUse = message.content.some((b) => b.type === "tool_use");
if (hasToolUse && message.stop_reason !== "tool_use" && message.stop_reason !== "pause_turn") {
  throw new TruncatedToolInput(`tool input cut off by ${message.stop_reason}`);
}
```

Version matters here as well. Releases of `@anthropic-ai/sdk` before 0.121.0 run such a turn's tools anyway unless your code stops the loop.